**Q: I do generative art as a hobby, mostly flow fields. Does the Document Skills plugin for Claude have anything for making art with code, and what library does it use?**

It does, and the library is p5.js. The skill is called algorithmic-art, and the Document Skills listing in the Claude marketplace describes it as creating algorithmic art "using p5.js with seeded randomness and interactive parameter exploration." Flow fields are among the request types that its description names outright, together with creating art using code, generative art and algorithmic art. A request for a flow-field piece therefore falls within what algorithmic-art is meant to handle.